After tightening monthly caps across several teams, Henrik, the Primary Owner of a manufacturing company's Claude Enterprise organization, starts hearing scattered complaints that people have hit their ceiling. He has been collecting names from emails to guess how widespread the problem is.

The "Blocked by a spend limit" section gives him that view directly. It sits at the top of Organization settings > Usage and shows how spend limits are affecting the organization.

What Henrik sees depends on his plan type. The section is built for usage-based Enterprise plans. An organization without usage-based seats sees only how many members are blocked or near their limit right now. If the caps turn out too tight, he can adjust a group's per-user limit from the "By group/tier" tab with "Edit limit," though members with individual limits stay on those.